**`client.async().messages().create(params)`**

This Anthropic Java SDK expression sends a Claude API message request asynchronously from a synchronous client. `client` is the default `AnthropicClient`, which runs synchronously, and the `async()` call in the middle of the chain switches to asynchronous execution. The result type becomes `CompletableFuture<Message>` rather than `Message`.

```java
AnthropicClient client = AnthropicOkHttpClient.fromEnv();

MessageCreateParams params = MessageCreateParams.builder()
    .maxTokens(1024L)
    .addUserMessage("Hello, Claude")
    .model(Model.CLAUDE_OPUS_5_6)
    .build();

CompletableFuture<Message> message = client.async().messages().create(params);
```